Dispatchers at a courier company want a new command on their deliveries screen that marks a parcel as handed over. Siobhan, the developer, has to add the interaction and work out which code should run when that logic switches on and off. The application is built with DevExpress XAF (eXpressApp Framework).

In XAF, UI logic and user interaction are implemented with Controllers and Actions, and the Dx Xaf plugin in the Claude marketplace covers them in its `devexpress-xaf-controllers` skill. The skill's description names three controller types:

```
ViewController
ObjectViewController<ViewType,ObjectType>
WindowController
```

It also covers lifecycle stages such as `Activated` and `Deactivated`. For Siobhan, the new command falls under Controllers and Actions, and her question about switching on and off concerns those two lifecycle stages, so `devexpress-xaf-controllers` is the Dx Xaf skill that addresses both.